A single recipient is enough to make an offer of advisory services an advertisement if the message contains backtests, projections, targets or similar hypothetical performance. Two situations escape that result: a one-on-one communication to a private fund investor, and a reply to an unsolicited request for that same hypothetical performance. This is how the SEC compliance checklist in Anthropic's Claude for Financial Advisors plugin, a snapshot as of July 2026, states one of the advertisement tests of the Marketing Rule, Rule 206(4)-1.